# Decision guide: which control for which design choice

The design-playground template in the playground skill (Playground plugin, repository anthropics/claude-plugins-official) pairs each kind of design decision with a type of control. A playground is a single HTML file with controls, a live preview and a copyable prompt. These questions lead to the control the template names.

1. **Is the decision a size, spacing or radius?** Use a slider. The template's example is border-radius 0–24px.
2. **Is it a feature that is either on or off?** Use a toggle, as for showing a border or a hover effect.
3. **Is it a choice from a set?** Use a dropdown, as for font-family or easing curve.
4. **Is it a color?** Use hue, saturation and lightness sliders. Shadow color and accent are the examples given.
5. **Is it layout structure?** Use clickable cards, such as sidebar-left / top-nav / no-nav.
6. **Is it responsive behavior?** Use a viewport-width slider, which lets the user watch a grid reflow at breakpoints.

Several of the template's example topics involve such decisions at the scale of a page or a design system. A layout builder deals with sidebar width, content max-width, header height and grid. A typography scale sets base size, ratio and line heights across h1-body-caption. A color palette generator starts from a primary hue and derives secondary, accent and surface colors. Dashboard density relies on one airy-to-compact slider that scales everything proportionally.